Claude Opus 5.6 and Claude Sonnet 5.6 differ in where they get Resumable Messages, the Messages API beta that continues a stopped turn with a resumption token. This is how four cloud platforms list them:

| Platform | Claude Opus 5.6 | Claude Sonnet 5.6 |
| --- | --- | --- |
| Amazon Bedrock | Not listed | Not listed |
| Amazon Bedrock (bedrock-runtime) | Not listed | Not listed |
| Claude Platform on AWS | Listed | Listed |
| Microsoft Foundry (hosted on Azure) | Not listed | Listed |